**Q: I'm just getting started with the Claude Compliance API. Is there an event for when a parent organization gets put under centralized management?**

There is: the activity type `parent_organization_centralized_management_enrolled`, whose schema object is `ParentOrganizationCentralizedManagementEnrolled`. It records that a parent organization was enrolled in centralized management, and it comes back in the `data` array of `GET /v1/compliance/activities`.

Two fields are not marked optional. One is `actor`, and the other is `parent_organization_id`, a string identifying the parent organization that was enrolled. Use `parent_organization_id` to learn which parent the enrollment concerns, because `organization_id` and `organization_uuid` on this activity are optional and can be null. The activity may also carry `id`, `created_at` and a `members` array.